# How to Test and Debug a Claude Code Plugin Command

These steps follow the development tips in the command-development skill of the plugin-dev plugin, found in the anthropics/claude-plugins-official repository. Lines that put `!` before a backticked command use bash-execution syntax and belong inside the command's Markdown file. `${CLAUDE_PLUGIN_ROOT}` is the environment variable that command files use to reach the plugin's own files.

**Step 1. Run the command with the plugin installed.**

```bash
cd /path/to/plugin
claude /command-name args
```

**Step 2. Confirm that the plugin root expands.** Add this debug output to the command and check that it prints a path:

```markdown
!`echo "Plugin root: ${CLAUDE_PLUGIN_ROOT}"`
```

**Step 3. Repeat the test from other working directories.**

```bash
cd /tmp && claude /command-name
cd /other/project && claude /command-name
```

**Step 4. List the plugin's resources.** Two listings show whether the scripts and configuration files exist:

```markdown
!`ls -la ${CLAUDE_PLUGIN_ROOT}/scripts/`
!`ls -la ${CLAUDE_PLUGIN_ROOT}/config/`
```

When the command depends on one particular file, the skill's resource validation pattern verifies that the required file is present and prints YES or NO:

```markdown
Check exists: !`test -f ${CLAUDE_PLUGIN_ROOT}/path/file && echo "YES" || echo "NO"`
```

**Step 5. Check the frontmatter if a bash line fails.** The skill's examples warn that a line like the following will fail without Bash permission:

```markdown
!`bash script.sh`
```

The remedy is to declare the tool in the YAML frontmatter at the top of the command file, for example:

```markdown
---
allowed-tools: Bash(*)
---
```